A team lead handing Claude a table of weekly signups wants to know what happens between the request and the finished picture. The graphing skill in the claude-tag-data-viz plugin (anthropics/claude-tag-plugins) lays out four steps. First, Claude looks at the data and decides what kind of chart it deserves. Second, it infers colors from context. Third, it writes a short script in its scratchpad that imports the chartkit helper module, builds the figure with plain matplotlib (or a Recharts component when the output is interactive), calls `finish` to add the title and caption frame, and saves. Fourth, it renders the chart and looks at the result before handing it over, fixing and re-rendering as needed.